A developer of a plant-care app wants Claude Haiku 4.5 to do a little reasoning before diagnosing yellow leaves. A first draft allots 500 tokens to reasoning, and a second makes the reasoning allowance equal to the total output limit.

Both drafts break the rules of extended thinking, the deprecated Messages API feature that gives earlier models a fixed thinking budget. It is turned on by setting `thinking` to `{"type": "enabled"}` with `budget_tokens`. The budget has a floor of 1,024 tokens, which rules out 500. It also has to be smaller than `max_tokens`, leaving space for the answer, so equal values fail the rule too.

These arguments to `client.messages.create` in the Python SDK satisfy both conditions:

```python
max_tokens=16000,
thinking={"type": "enabled", "budget_tokens": 1024},
```